**Key principles in the claude-md-improver templates reference**

The `templates.md` reference file belongs to the claude-md-improver skill, which ships in the claude-md-management plugin in Anthropic's claude-plugins-official GitHub repository. It sets out four key principles for a CLAUDE.md file, the file that holds project memory for Claude. The file should be concise, with dense, human-readable content and one line per concept when possible. It should be actionable, meaning its commands are copy-paste ready. It should be project-specific, recording patterns unique to the project instead of generic advice. It should be current, so that all information reflects the actual state of the codebase.